Tomás manages collaboration tools for an architecture firm. The firm's interiors team has its own Slack workspace, and the structural engineers share one busy channel. He wants @Claude adjusted for the whole interiors team in one place, and separately for that single engineering channel. The config-guide skill in Anthropic's claude-tag-troubleshoot plugin describes the mechanism as an agent scope: an overlay on @Claude's agent (its unit of identity and configuration) that is bound to a specific Slack surface. There are two kinds. A workspace agent scope applies to every channel in one Slack workspace, which fits the interiors team. A channel agent scope applies to exactly one channel, which fits the engineers. Tomás therefore needs one workspace agent scope for interiors and one channel agent scope for the engineering channel.